**Deciding whether v2 beats v1**

A model migration or a v1 versus v2 change in a Claude app raises an inherently comparative question. Scoring each version alone and subtracting is one approach, but judges are better at "which of these two is better" than at assigning one output an absolute score. When criteria are fuzzy, showing the judge the input with both outputs, usually the current system's and the baseline's, tends to give more accurate results. A short rubric can be supplied if wanted. This method is pairwise blind comparison.